**Help desk questions from Claude Enterprise members with custom roles**

These answers apply to Enterprise plan members whose role is set to "Custom."

*I signed in and only see my settings page.* None of your custom roles grant product access, so no products are available to you.

*A feature says "Contact your admin to request access to this feature."* Your roles don't include that capability. The other message, "This feature is disabled for your organization.", means the feature is off at the organization level. In both cases the feature is greyed out or hidden.

*Why can't I choose a certain model or a higher effort level?* Each custom role has a Models tab in the role editor that sets permitted Claude models, the maximum effort level for each, and the role's default model and effort. A model that is disabled at the organization level cannot be granted by any role.

*A colleague has a connector that isn't in my menu.* A connector blocked for your role is not listed. If only one tool is blocked, the connector appears and the tool is grayed out with "This tool is not enabled for your role. Contact your administrator." A lock icon marks a tool capped at "Always ask," which works but needs your confirmation before each call in chats and in tasks you start.

*The tool looks enabled on my phone but won't run.* Claude Mobile on iOS and Android strips blocked tools from Claude's view and rejects calls to them. Its settings may still show them as active until interface updates ship.

*"Allow for all tasks" is grayed out in Claude Cowork.* The organization setting Allow "Always allow" for connector tools is off, which is its default. Roles can't override it, so you approve write-capable tools per task.